**Q: Is there any way for our security team to find out when someone alters Claude Code's configuration in the middle of a session, or even stop the change?**

The `ConfigChange` hook event handles this. Claude Code 2.1.49 (February 19, 2026) added it, and it fires when configuration files change during a session.

The release notes gave it two uses. One was enterprise security auditing, where a hook on the event lets you keep track of changes. The other was blocking settings changes, which is optional, so a team can audit without blocking or choose to do both. Note the condition on when it fires: the event covers configuration files that change during a session. It requires version 2.1.49 or later.